`mcp-proxy`, the tunnel stack's own proxy in a Claude Enterprise MCP tunnel, is one end of a second TLS session, and Anthropic is the other end. MCP requests and responses travel in that session, which runs inside the connection that a forward proxy inspects. As a result, TLS inspection doesn't let the forward proxy read those requests or responses.